**Why must I supply `issuer_url` for an on-prem cluster when registering it with Claude? Should I open a firewall hole for it?**

No firewall change is needed in `inline` mode. An on-premise Kubernetes federation issuer for Claude API Workload Identity Federation has three fields, `name`, `issuer_url` and `jwks`:

```json
{
  "name": "onprem-k8s",
  "issuer_url": "https://kubernetes.default.svc.cluster.local",
  "jwks": {
    "type": "inline",
    "keys": [{ "kty": "RSA", "kid": "...", "n": "...", "e": "AQAB" }]
  }
}
```

With `"type": "inline"`, Anthropic never attempts to connect to `issuer_url`. The value serves one purpose: it is compared with the `iss` claim in the pod's JWT. So enter the issuer URL your cluster actually reports, and supply the cluster's keys in `jwks.keys`.